**We don't have a Connectors Directory listing yet. Can I still try embedding our website in our MCP App?**

Possibly, by adding your server to Claude by URL as a custom connector. Embedded sites for custom connectors reach only a limited set of organizations, and not every conversation.

1. Declare the site's origin in `_meta.ui.csp.frameDomains`.
2. Let Claude frame the site. Compute the sandbox host (the host that serves the view) for your test address, since it derives from the server URL.
3. Add the server as a custom connector.
4. In Claude on the web, start a conversation with the unified Claude experience, which combines chat and Cowork.
5. Ask Claude to open the view, naming your connector.
6. Allow the origins.
7. Confirm that the site renders.